# Troubleshooting: maintainers disagree on `P0` or `P1` for an MCP SDK bug

**Symptom.** A bug in a Model Context Protocol (MCP) SDK has drawn many reports. One maintainer wants to label it `P0` and another wants `P1`.

**Cause.** The two priority labels measure different things. `P1` marks a significant bug affecting many users. `P0` means critical, which covers core functionality failures and high-severity security issues. The number of affected users is not part of the `P0` definition.

**Resolution.** The MCP SDK tier rules give two ways for an issue to be `P0`, and either one is enough.

1. *Security test.* The issue is a security vulnerability with a CVSS score (a vulnerability severity score) of 7.0 or higher, which is High or Critical severity. A score of exactly 7.0 passes this test, and a score of 6.9 does not.
2. *Core functionality test.* The failure prevents basic MCP operations. These are establishing a connection, exchanging messages, and using the core primitives, namely tools, resources and prompts.

If the bug passes either test, label it `P0`. For example, an SDK release in which messages can no longer be exchanged passes the second test even though no vulnerability is involved. If the bug passes neither test but is significant and widely felt, `P1` is the label that describes it.

**Why the choice matters.** Critical bug resolution time, one of the metrics behind an SDK's tier, runs from the `P0` label to the closing of the issue. The limit is 7 days for Tier 1 SDKs and two weeks for Tier 2 SDKs, and Tier 3 has no requirement.